When a budgeted Claude Managed Agents session hits its spending cap, a client reading `GET /v1/sessions/{id}/events/stream` sees the pause unfold from the threads upward. Each thread reports first as it pauses, through `session.thread_status_idle` with the stop reason `budget_reached`. A snapshot of usage and cost comes next, as `session.usage`. The session itself goes idle last, in a `session.status_idle` event whose `stop_reason` is also `budget_reached`.